**Q: Sometimes I have an exact reference for a paper, and sometimes I only have a vague topic or a lab's name. Can Claude handle both cases with Lacuna Research?**

It can handle both. For open-ended questions, the Lacuna Research connector lets Claude search five kinds of things: papers, authors, venues, institutions and research directions. When you already know which paper you want, Claude can look it up directly using any of three identifiers: an arXiv ID, a DOI (digital object identifier) or an OpenReview link. So a topic or an institution's name works as a starting point for search, and a pasted OpenReview link works for a direct lookup. Lacuna's coverage is machine learning and AI research.